**Q: If one of Kodif's AI agents does something odd, how would a human find out why?**

Kodif, a customer support automation platform that uses Claude in Amazon Bedrock, shows detailed reasoning for every AI action. According to Anthropic's case study, the company emphasizes explainable interfaces, meaning ones that let human operators understand and monitor AI decisions. With the reasoning visible, support teams can debug issues and improve their knowledge base in real time. The case study says this transparency shifts support agents from handling repetitive tasks to enhancing the AI systems while focusing on complex customer needs.